**`/vendor-review` (Operations plugin)**

`/vendor-review` is a skill in the Operations plugin, which Anthropic publishes in its GitHub repository anthropics/knowledge-work-plugins. It evaluates a vendor through a structured analysis of four areas (cost, risk, performance and fit) and finishes with a recommendation. The user types the command followed by a vendor name or a proposal. The skill file shows the usage and the argument hint like this:

```
/vendor-review $ARGUMENTS
```

```
argument-hint: "<vendor name or proposal>"
```